**I assumed the "Chat" toggle only affected conversations and that projects had their own switch. Is that right?**

Its reach is wider than conversations. In the Compliance API's effective organization settings (GET `/v1/compliance/organizations/{organization_id}/settings`, the state actually enforced for an organization), the boolean `chat_enabled` corresponds to the admin setting "Chat". It reports whether members can use chat, and that same setting controls whether they can use projects outside Cowork. If you want to know whether projects are usable outside Cowork, check `chat_enabled`.

A similarly named boolean answers a different question: `chat_cowork_unified_enabled`, labeled "Chat and Cowork unified" for admins, reports whether unified Chat and Cowork is on.